Nadia has written several Model Context Protocol (MCP) servers that talk over stdio and HTTP. Now she is building an interactive chart that renders inside the chat, and she starts sketching an HTTP endpoint so the chart can talk to the chat application.

That endpoint is unnecessary. Her chart is an MCP App, and MCP Apps use their own dialect of MCP. The dialect is built on JSON-RPC like the core protocol, but its transport is postMessage instead of stdio or HTTP. The app runs in a sandboxed iframe and exchanges messages with the host, the application that renders it.

Part of the vocabulary is already familiar to her. Some messages are shared with regular MCP, such as `tools/call`, which the chart uses to request a tool call. Others are specific to apps, such as `ui/initialize`, and most new methods carry the `ui/` prefix.